The owner of a small print shop keeps working out quotes by hand. He wants a simple tool that calculates prices and sits on his Windows computer, but he has never written software.

What he needs is a Claude artifact. An artifact is something a person makes by describing it to Claude, and Anthropic gives a dashboard and a pricing calculator as examples. The shop owner would describe the calculator he wants in his own words.

Artifacts have three abilities that bear on his case. They can use live data. Users can ask Claude questions in them, so he could raise a question while working in the calculator. They can also be installed as apps on Mac or Windows, which puts the calculator on his shop computer as an app.